**When a refused Claude request isn't retried: check the namespace**

If a refusal came back with no fallback attempt, look at how the call was made. Anything other than a beta-namespace Create a Message call goes through without changes, and streaming doesn't alter that rule. In PHP on Microsoft Foundry or Amazon Bedrock (`bedrock-mantle`), the client lacks a beta namespace entirely, so the retry has to be your own code. These limits define the scope of the Claude SDKs' client-side refusal fallback middleware, a beta feature.